Developers who aren't using Python still need an MCP SDK next to the Anthropic SDK to turn a Model Context Protocol (MCP) server's tools into Claude Managed Agents (beta) custom tools. Rust projects run `cargo add rmcp --features client,transport-streamable-http-client-reqwest`, and Ruby projects run `bundle add mcp faraday event_stream_parser`. PHP uses `composer require mcp/sdk`, Java depends on `com.anthropic:anthropic-java-mcp`, and C# uses `dotnet add package ModelContextProtocol`. For Go the command is `go get github.com/modelcontextprotocol/go-sdk`, and for TypeScript it is `npm install @modelcontextprotocol/sdk`.